"Access managed by your organization" is the page that refuses a person after sign-in when an identity provider is set to "Only people in its SCIM directory" and its directory doesn't list them. Those people don't see the provider after entering their email address, but they can still reach it from its tile in the identity provider's app dashboard or from Claude Desktop's one-click sign-in. Both routes end in this refusal. The behavior is part of split domains, in beta for Claude parent organizations enrolled in centralized management, on Enterprise plans and Claude Platform.